**Replacing a broad session hold without changing policy order**

A value of `3650` for the chat, task, and Code retention keys replaces a broad hold in Claude Desktop on third-party (3P), with existing policies left in their order and none added. Put it in the gateway's catch-all policy (`match: {}`) or the Enterprise Admin Console's organization-wide settings, wherever the hold sits, and in each policy that sets `chatSessionRetentionDays`, `taskSessionRetentionDays`, or `codeSessionRetentionDays`. A Claude apps gateway and devices before version 19.28495.0 use `coworkSessionRetentionDays` for tasks. Such a hold extends to users of any policy that omits it. Its key, unread since December 17, 2026, is `sessionRetentionHold`.